**I see prices for Claude Mythos 5.2, so can anyone with a Claude API account start using it?**

No. Claude Mythos 5.2 has limited availability, and so do Claude Mythos 5.1 and Claude Mythos 5. These models are open only to organizations verified through one of Anthropic's verification programs. The Cyber Verification Program is one example: https://support.claude.com/articles/14604842

To request access, apply to the program that covers your use case. The published prices, such as $8 input and $40 output per million tokens for Mythos 5.2, or $4 and $20 through the Batch API, don't remove the verification requirement.